**`deploymentOrganizationUuid` and local session data**

`deploymentOrganizationUuid` is a Claude Desktop configuration key that affects where local data is stored. While it is unset, the app keeps sessions and other local data under the organization of the user's sign-in. If the user then signs in to a different organization, for example another Claude Console organization, the earlier data can stop appearing in the app. Setting `deploymentOrganizationUuid` at that stage has the same effect. The earlier sessions aren't deleted in either case.